Three tasks sit on Dmitri's board at a recruiting-software startup: decide how the app signs in to Zoom, let candidates join interviews, and record those interviews automatically.

The Zoom plugin for Claude, from `anthropics/knowledge-work-plugins`, has a slash workflow for each of them. For sign-in, `/setup-zoom-oauth` chooses the auth model, the scopes and the redirect flow for a Zoom app. For the interviews themselves, `/build-zoom-meeting-app` builds an embedded or managed Zoom meeting flow. The recorder falls to `/build-zoom-bot`, which builds bots, recorders and real-time meeting processors.

Each workflow is a skill in the plugin, defined in `skills/setup-zoom-oauth/SKILL.md`, `skills/build-zoom-meeting-app/SKILL.md` and `skills/build-zoom-bot/SKILL.md`. Dmitri picks the command that matches the task in front of him.